Marta runs IT operations for a regional food wholesaler. Over the years her team has wired each supplier directly to the ordering system, one connection at a time, and several suppliers still drop files on a server. Changing one link now risks breaking others, and the sales staff want stock data immediately. She wants to explain to her director why the upkeep keeps growing.

Anthropic's Code Modernization Playbook, a guide on claude.com, describes her situation. It says that legacy integration patterns create significant maintenance burdens, and it names two causes. Point-to-point integrations, where one system connects directly to another, evolve into complex webs of dependencies. File transfer protocols struggle to meet real-time requirements. Marta can sort her problems under those two headings: the tangled supplier links belong to the first, and the slow stock data belongs to the second.